`mcp-client-2025-11-20` is accepted as the beta header for the MCP connector on every platform that offers the feature, and so is `mcp-client-2026-11-21`. The MCP connector lets a Claude Messages API request call tools on remote Model Context Protocol (MCP) servers, and because it is in beta, the request has to include a beta header. The four platforms that take either value are the Claude API, Claude Platform on AWS, Claude Models on Google Cloud (Anthropic managed), and Microsoft Foundry.